The text editor tool and the bash tool complement each other in the Claude API. The text editor tool views and modifies text files, and the bash tool lets Claude request shell commands that the application runs. With both in a request, Claude edits a file through the first and then asks, through the second, for the command that runs that file.